**Q: I set up token refresh with HTTP Basic client authentication and now want the POST-body style instead. That's a simple in-place tweak, isn't it?**

It isn't. In the Anthropic Terraform provider's `anthropic_beta_vault_credential` resource, `auth.mcp_oauth.refresh.token_endpoint_auth` offers three optional nested blocks: `client_secret_basic`, `client_secret_post` and `none`. The first two cannot be added or removed in place, so configuring or removing either destroys and re-creates the resource. Your switch removes `client_secret_basic` and configures `client_secret_post`, which means a replacement. The `none` block cannot be updated in place either, and changing it also destroys and re-creates the credential.